# Pairing Session: Planning a Museum Guide Chatbot in Go

Two developers are sketching a chatbot that answers visitor questions through the Claude API, using the Anthropic Go SDK and Claude Opus 5.6.

**Ines:** Do I have to pass the API key when I build the client?

**Dev:** No. `anthropic.NewClient()` works with empty parentheses, since the key falls back to `os.LookupEnv("ANTHROPIC_API_KEY")`. To supply it in code, import `github.com/anthropics/anthropic-sdk-go/v2/option` and write `anthropic.NewClient(option.WithAPIKey("my-anthropic-api-key"))`.

**Ines:** Ours is a service account key scoped to the organization.

**Dev:** Then send the workspace ID in the `anthropic-workspace-id` request header. Personal keys with organization scope follow the same rule, and the SDK offers a per-request option for it. Workload Identity Federation is also among the authentication options.

**Ines:** Where do the guide's standing instructions go?

**Dev:** That is the system prompt. It belongs in the `System` field, a `[]anthropic.TextBlockParam` whose elements set `Text`.

**Ines:** And who remembers what the visitor said earlier?

**Dev:** Our code does. We hold the history in a `[]anthropic.MessageParam` and send it as `Messages` with every call. After a reply, we append it with `ToParam()`, then append the visitor's next line.

```go
messages := []anthropic.MessageParam{
	anthropic.NewUserMessage(anthropic.NewTextBlock("What is a fresco?")),
}

message, err := client.Messages.New(context.TODO(), anthropic.MessageNewParams{
	Model:     anthropic.ModelClaudeOpus5_6,
	MaxTokens: 1024,
	System: []anthropic.TextBlockParam{
		{Text: "You are a concise museum guide."},
	},
	Messages: messages,
})
if err != nil {
	panic(err)
}

messages = append(messages, message.ToParam())
messages = append(messages, anthropic.NewUserMessage(
	anthropic.NewTextBlock("How does it differ from a mosaic?"),
))
```

**Ines:** So the second `client.Messages.New` call carries three entries: question, answer and follow-up.